Structured data from travel sites, maps, search engines, e-commerce and social media is what one connector in the Claude marketplace says a user can get through it. Its listing extends the offer beyond those categories to any other website. The connector making this claim is Apify, a marketplace of web scraping and data extraction tools.